**Code review: moving message helpers to the Anthropic Python SDK v2**

The pull request upgrades `anthropic` to 2.0.0, the first Python release to use Claude API version `2026-10-21`, and leaves this code untouched:

```python
greeting = MessageParam(role="user", content="Hello")

class StoredMessage(MessageParam):
    id: str

def to_message(role: Literal["user", "assistant"], text: str) -> MessageParam:
    return {"role": role, "content": text}

def body(message: BetaMessageParam):
    return message["content"]
```

**General note.** In v1, `anthropic.types.MessageParam` was a single `TypedDict`. It is now a union of `UserMessageParam`, `AssistantMessageParam` and `SystemMessageParam`. `anthropic.types.beta.BetaMessageParam` likewise unites `BetaUserMessageParam`, `BetaAssistantMessageParam` and `BetaSystemMessageParam`. The fields and values of the requests the SDK sends are unchanged, and annotations like `list[MessageParam]` still work.

**`greeting` (blocking).** Calling the union raises a `TypeError`. Use a dict:

```python
greeting: MessageParam = {"role": "user", "content": "Hello"}
```

**`StoredMessage` (blocking).** Subclassing `MessageParam` or `BetaMessageParam` raises a `TypeError` too. Inherit from a role's type, for example `UserMessageParam`.

**`to_message` (type checking only).** Since `role` can hold more than one role, the dict matches none of the union's members. Build it per role:

```python
def to_message(role: Literal["user", "assistant"], text: str) -> MessageParam:
    if role == "user":
        return {"role": "user", "content": text}
    return {"role": "assistant", "content": text}
```

**`body` (type checking only, beta types).** `BetaSystemMessageParam` makes `content` optional, so pyright reports the subscript. Switch to `message.get("content")`, or confirm first that `message["role"]` is not `"system"`.

**One more thing to search for.** In the beta types, the keys `clear_at` and `output_config` belong to `BetaSystemMessageParam`. The type checker won't allow them on a user or assistant message.